A coding assistant at a veterinary clinic software company keeps writing Claude API calls from memory, and the engineer reviewing its pull requests has started pasting documentation paragraphs into the chat by hand before every task. The copying is slow, and the pasted text goes stale.

The recommended way for an agent session to read the current Claude Platform documentation on platform.claude.com is the Claude Platform docs MCP server. An MCP server supplies tools that an agent can call, and this one supplies four: `search_docs`, `get_doc`, `get_navigation` and `get_api_endpoint`. When `search_docs` and `get_doc` are available in the session, the assistant should use them to read the pages it needs. If the server's tools are missing, or a call to one of them fails, the assistant falls back to a web fetch tool or `curl`, since documentation URLs ending in `.md` return Markdown.